# How to build and test a first skill in Claude Code

A skill is a set of instructions that Claude Code adds to Claude's toolkit. These steps create `summarize-changes`, which summarizes uncommitted git changes and flags risks.

**1. Make the folder.** Put it in your personal skills folder so that it is available across all your projects:

```bash
mkdir -p ~/.claude/skills/summarize-changes
```

**2. Write the file.** Save this as `~/.claude/skills/summarize-changes/SKILL.md`:

```yaml
---
description: Summarizes uncommitted changes and flags anything risky. Use when the user asks what changed, wants a commit message, or asks to review their diff.
---

## Current changes

!`git diff HEAD`

## Instructions

Summarize the changes above in two or three bullet points, then list any risks you notice such as missing error handling, hardcoded values, or tests that need updating. If the diff is empty, say there are no uncommitted changes.
```

Every skill's `SKILL.md` has these two parts. The YAML frontmatter between the `---` markers tells Claude when to use the skill, and its `description` helps Claude decide when to load it automatically. The markdown underneath holds the instructions Claude follows when the skill runs. This file sets no `name`, so the directory name becomes the command; a frontmatter `name` would take that role if present.

The `` !`git diff HEAD` `` line is dynamic context injection. Claude Code executes the command and swaps the line for its output before Claude sees the skill content, so the summary rests on your actual working tree instead of guesses from open files.

**3. Try it.** Make a small edit in a git project and run `claude`. Ask "What did I change?", which matches the description and lets Claude invoke the skill automatically, or type `/summarize-changes` to invoke it directly. Either route should return a short summary of the edit and a list of risks.